**Deciding between TLS fixes and a network check during a Claude Code install**

A Claude Code installation that can't get the version from the download server needs one of two responses, and the last part of the error text tells you which. A certificate complaint such as `unable to verify the first certificate` calls for the TLS or SSL connection fixes. Anything else calls for checking network connectivity. The error that carries this trailing reason is `Failed to fetch version from downloads.claude.ai`.